A grant-writing assistant has three sluggish steps: lookups through a connected funding database, analysis code that Claude writes, and the nonprofit's own budget export. The developer hopes to push all three into the background.

Only the export qualifies. On the Claude Messages API, async tools are for custom tools that the application runs, answered with `status: "running"` and completed later. Server tools, the MCP connector and programmatic tool calling can share the request, but their own calls can't be async.

One trap affects the export itself. A `tool_use` block whose `caller` field names code execution was made by Claude's code, needs a final result, and the code waits about 4 minutes for it. To keep the export async, leave `allowed_callers` out of the tool or set:

```json
"allowed_callers": ["direct"]
```